Architects using a drafting plugin type short requests such as "move this door", yet the Claude API call behind each one is huge. Printing a request, the developer finds a building-materials glossary, definitions for every tool that the plugin offers, and a very large screenshot of the floor plan.

Input hygiene is the lever for this: removing or deferring input so that the bill drops without lowering output quality. Its savings ceiling, the most it could save, is a share of input spend. She works out how much of that spend goes to reference material (the glossary), tool schemas (the definitions) and oversized media (the screenshot), and counts only the part that could be removed or deferred. Tool schemas that every request needs stay out of the figure. If she also sizes prompt caching for the glossary, the two ceilings claim the same tokens and cannot be added.